Dele is a career adviser who has only ever given advice in person. He now wants to sell it three ways on Kajabi: a self-paced class, one-to-one meetings and a workbook that buyers can save. He asks whether Claude can set these up and put them on sale.

The Kajabi connector for Claude includes five product and offer tools that match his plan. `create_course` is the one for the class. `create_coaching` and `create_coaching_session` cover the coaching product and its sessions. `create_download` fits the workbook, and `create_offer` creates an offer. These tools line up with what the connector's marketplace listing says Claude can do: build courses and coaching products and manage offers directly inside Kajabi. Dele adds the connector with "Add to Claude" and asks Claude for each product in turn.